**Q: I'm starting a new Claude API project and an old tutorial tells me to set `budget_tokens` so the model reasons first. Is that still the way to do it?**

Not for new work on models that offer adaptive thinking. That tutorial describes extended thinking on Claude Platform: thinking type `"enabled"` with a fixed thinking budget set through `budget_tokens`. Extended thinking is now a deprecated setting for earlier models, and its remaining place is where adaptive thinking isn't available, such as Claude Opus 4.5 and Claude Haiku 4.5. The migration path for requests that set `budget_tokens` is to move them to adaptive thinking and effort. If you picked Claude Opus 4.6 or Claude Sonnet 4.6, both support adaptive thinking and effort, so build on those instead of a fixed budget.